Content blocks are the indexed parts of a Claude Messages API response, and a web search stream mixes several types of them. An example `claude-opus-5-6` stream answering a New York City weather question was laid out as follows:

- Index 0: an introductory `text` block
- Index 1: the `server_tool_use` block with the search call
- Index 2: the `web_search_tool_result` block with the results
- Index 3: the `text` block where the answer starts
- Index 17: the last block

All of this arrived in a single stream, which finished with the `stop_reason` `"end_turn"`.